# Lookup table: the certificate step after `data/` is lost

When a Claude Enterprise MCP tunnel on Docker Compose loses all of `data/`, three questions settle the certificate step. Is there a current backup? Is this the first host or an added host? Which certificate option does the install use? "CA" below means certificate authority.

| Situation | Current backup restored | No current backup |
|---|---|---|
| Your own server certificate, any host | Copy in the current certificate | Copy in the certificate |
| Added host, without your own server certificate | Copy the certificate from the first host | Copy the certificate from the first host |
| First host, your own CA | Run the renewal command | Copy in your CA |
| First host, a CA that setup created | Run the renewal command | Run setup with a new token |

The renewal command runs from the deployment directory:

```bash
docker compose run --rm -T setup renew-cert --output=dir:/data --renew-before=720h
```

**Backup column.** Restore the directory first, matching its original owner and mode. The certificate step follows because a restored server certificate can be expired. Take the first row that matches, then create both containers again.

**No-backup column.** The directory is rebuilt, so it has to be created and the connect token stored before the certificate step. Once setup passes or the copy is finished, create both containers again, unless the switch to a CA that setup added has done so already. A new connect token adds one closing task: have an Owner revoke the old token.

For research preview tunnels, the table applies on release 3.0.0 or later.